A product manager at a fitness app company has a new feature on the roadmap and brings it to the product counsel with a simple question: is there anything we need to clear before launch? The counsel wants a structured first look before giving an answer.

The Legal plugin for Claude includes a skill called compliance-check for this stage. It runs a compliance check on a proposed action, product feature or business initiative, and it surfaces three things: applicable regulations, required approvals and risk areas. Because the skill works on proposals, the counsel can use it while the feature is still a plan.

She runs the check on the proposed feature and uses the three-part result as the starting point for her advice. The plugin's listing says that all outputs should be reviewed by licensed attorneys, so she verifies each item herself.